**Trying a different model once without editing the agent**

A one-off experiment with another model should not require changing the stored agent. In the Claude Managed Agents beta, `model` is an agent setting, as are `system`, `tools`, `mcp_servers` and `skills`; none of them is a top-level CreateSession field. A session-only change goes inside the session's `agent` value, with `type` set to `agent_with_overrides` and `version` optional. A `model` override does not carry over the agent's `effort` or `inference_geo`.

```json
"agent": { "type": "agent_with_overrides", "id": "agent_abc123", "model": "claude-opus-5-6" }
```